**`BetaUserProfileAction` in the Claude API**

`BetaUserProfileAction` is a type in the Action URLs reference for the Claude API's beta user profiles. It describes the action taken by the person who opens an action URL, which is a link that sends a profile's end customer to the Verification Portal. The type is discriminated by `type`, meaning that the value of that field identifies the kind of action. Its definition is:

```
BetaUserProfileAction = BetaUserProfileEnrollEndUserAction
```